**Writing your own cron schedule for a local Desktop task**

When the hourly, daily, weekday and weekly presets don't describe the timing you need, Claude Code Desktop accepts a cron expression such as `0 9 * * *`, which fires every day at 9:00 AM local time. Spelled-out day or month names won't work, so use numbers, with `0` rather than `7` for Sunday. The form also refuses anything more frequent than one run per hour. The schedule option that takes the expression is **Custom**, found in a local scheduled task's **Edit** form and in the full-page form.